Calling Get file metadata on a PDF attached to a claude.ai project never reveals its Microsoft Purview sensitivity label. For project files, the Compliance API omits `purview_sensitivity_labels` or sets it to `null` in both file metadata and chat messages. The file may still be labeled, and one other place is worth checking in this Claude Enterprise beta, except for Word and PowerPoint files in a project on claude.ai, which show no labels there either. That place is the Activity Feed, in activities such as `claude_project_file_uploaded` and `claude_project_document_uploaded`.